A quiz platform's staff draft trivia with Claude, and the editors want web lookups flagged for review. The developer wrote a regular expression that splits a tool identifier into a name and an eight-digit date, and he keys a second table on the tool group's name.

With Inference hooks (Claude Enterprise only), both values come from `tool_info` in a tool call frame, the request his AI security server gets when Claude produces tool calls. `tool_type` is the versioned type of a tool that Anthropic defines. It appears on every platform tool and some client tools, and it should be matched exactly rather than parsed for a name or date. In Python, with `block` as a `tool_use` block:

```python
flagged = block["tool_info"].get("tool_type") == "web_search_20250305"
```

`toolset_name` appears on some tools and names the server or group of tools the tool belongs to. It isn't a stable identifier, so it makes a poor table key.